A paralegal opens the weekly renewal report and finds no contracts listed, only an all-clear line at the bottom. She is about to tell her supervising attorney that nothing needs attention this week, but she remembers a lease that she thought was due soon.

Her doubt is well placed. The report comes from Renewal Watcher, a managed-agent template in Anthropic's anthropics/claude-for-legal repository, and its README warns: "Quiet weeks are not clean weeks." A contract that isn't surfaced may be missing from the CLM (the contract management system the agent scans), may be mis-tagged, or may already be past its notice window without the metadata reflecting that. The all-clear footer means the agent ran, not that nothing needs doing. What she can accurately report is that the run completed and surfaced nothing, and the lease is still worth looking up directly.